# Two engineers at a whiteboard: which Claude model and effort cells are still worth running?

Priya and Tomas were using their eval to cut the cost of a Claude API app. Their grid had model tiers as rows and effort levels as columns. The top tier had failed the quality floor at low effort and then passed, twice, at medium. That made it the incumbent, and its cost, c*, the number to beat.

Tomas wanted to run the top tier at high effort. Quality does not always climb evenly with effort, he argued, so they could not guess the score.

Priya answered that the score did not matter. Every cell to the right of a pass costs more than the pass. Whether high effort cleared the floor or not, it could not be the cheaper answer, so dropping the rest of the row needed no belief about quality.

Tomas then asked about the tier below. Priya said this was the one place where the search branches. After a fail followed by a pass on one tier, cells of the next tier down may still be probed if they project under c*. The overlap pits the smaller model working hard against the smarter model barely trying.

His spreadsheet put one lower-tier cell above c*, but it multiplied that tier's token prices by the incumbent's token profile, measured at a higher effort than the candidate's. Priya pointed out that the profile has to match the candidate's effort, or the estimate runs high by roughly the effort ratio. In one measured case such an estimate was 2.8× too high, and matching the effort flipped the verdict to cheaper than the incumbent. They recomputed the cell from a profile at its own effort before deciding whether to probe it.